`/build-zoom-bot`, the meeting-bot skill in the partner-built Zoom plugin for Claude, separates Zoom's technologies into a core path and optional additions. Meeting SDK and RTMS form the core implementation path, and step two of the workflow routes a project to them. Step three adds two more pieces when they are needed: the REST API, for meeting and resource management, and Webhooks, for asynchronous events.